Claude for Google Workspace is an add-on from Anthropic that adds Claude to Google Docs, Google Sheets, and Google Slides. It lets people work with Claude directly in the files they have open. Anthropic announced on October 6, 2026 that the add-on was in public beta and available on all paid Claude plans.